The deep research tools in the ZoomInfo plugin for Claude draw on more than ZoomInfo's own data. They blend that data with the user's own CRM (customer relationship management system), the user's conversation history, and other high-value data sources. The plugin's listing on claude.com says these tools "go further" than the search, enrichment, lookalike and recommendation tools that Claude also orchestrates.